**Q: If I fill in several match fields on a Claude API federation rule, is it enough for the incoming token to satisfy one of them?**

No, it has to satisfy all of them. The `FederationRuleMatch` object is the part of a Claude API federation rule that answers whether an incoming JWT (JSON Web Token) qualifies. Every field you populate must pass, and any field you omit is skipped. If you set both `subject_prefix` and `claims`, for example, a JWT that passes the `subject_prefix` check but fails the `claims` check does not qualify. If you leave `condition` out of that same object, it plays no part in the decision.